**Q: How much of a dashboard can Grafana Assistant build?**

The whole thing. Grafana Assistant, the Claude-powered assistant from Grafana Labs, creates entire dashboards with multiple panels. It selects the visualizations, writes the titles and descriptions, and handles where each panel is placed. Anthropic's case study noted that these tasks typically require significant time and expertise, and said that tasks like dashboard creation now happen in minutes through natural language conversation. Teams can then focus on interpreting insights and taking action instead of wrestling with query syntax.